Sending a workspace ID header with every Claude API request is the practice for one kind of Developer API key on Claude Platform: the kind scoped to the organization, where the header selects the workspace. The other kind is confined to a single workspace and reaches nothing outside it. When that single workspace is the organization's default workspace, its `wrkspc_` ID can be read from the key's `scope` field.